**Troubleshooting: a self-hosted Managed Agents session waits with nothing to answer**

*Symptom.* A Claude Managed Agents session running in a self-hosted sandbox emits `session.status_idle` with `stop_reason.type` equal to `requires_action`. The client keeps reading the event stream, and the session makes no progress.

*Normal meaning of this stop reason.* `requires_action` ordinarily says that the agent is blocked on the client. Either a tool call needs a confirmation or a custom tool needs its result. The usual response is to send the missing event and stay in the loop.

*Check.* Look for something pending that the client could answer:

- an `agent.tool_use` or `agent.mcp_tool_use` event that evaluated to `ask`, meaning it awaits an allow or deny decision;
- an `agent.custom_tool_use` event.

If one exists, answer it. If none exists, the self-hosted exception applies.

*Cause.* The worker claimed a work item and failed it. A memory-store mount error is the typical reason. That error is logged only on the worker host, so the host is where to look for it.

*Fix.* Stop treating this idle as something to `continue` past indefinitely. Surface the failure, repair the host, and then send `user.interrupt`, which re-queues the work. In the TypeScript SDK:

```ts
await client.beta.sessions.events.send(session.id, {
  events: [{ type: 'user.interrupt' }],
})
```

*A failure that looks different.* An idle event whose stop reason is `retries_exhausted` is a terminal failure. The client breaks out of the stream loop for that one and calls `sessions.retrieve()` to inspect the error state.